**Can my app set a "remind me about this message" in Zoom Team Chat?**

It can, through the Chat Reminder tag of the Zoom Team Chat API, which has three operations. POST `/chat/messages/{messageId}/reminder` creates a reminder message (`createReminderForMessage`). DELETE on the same path deletes the reminder for that message (`deleteReminderForMessage`). GET `/chat/reminder` lists reminders (`listReminders`).

Creating and deleting are therefore tied to a specific `messageId`, while listing uses its own path with no path parameter. The Zoom plugin's `team-chat.md` reference in anthropics/knowledge-work-plugins records these endpoints relative to the base URL `https://api.zoom.us/v2`, and it advises checking the Zoom API Hub operation page for exact scopes.